**Q: Checking my understanding of ncr-writeup: even if a location holds none of the suspect parts, it still has to show up in the NCR?**

Correct. The ncr-writeup skill in Anthropic's Claude for Manufacturing plugin requires a nonconformance report (NCR) to address all five containment locations, including any with a zero quantity. The five are `installed_at_customer`, `at_customer`, `in_transit`, `wip_at_machine` and `finished_goods`. The skill's reason is that an omitted location reads as "none there" rather than "not checked," so leaving one out tells the reader something that may never have been verified. It also keeps two states separate: `checked: false` is not `qty: 0`. A location nobody has checked differs from one that was checked and found empty.